A new maintainer reviewing pull requests for the Anthropic SDK for Java keeps leaving the same kind of comment: the code is written in Kotlin, but it has to suit people calling it from Java, and she wonders whether anything checks that automatically.

The anthropics/anthropic-sdk-java repository has a module for this, `anthropic-java-detekt-rules`. It contains custom rules for detekt, the checker that the repository's `./scripts/lint` script runs alongside ktfmt. The rules encode the Java SDK house style, described as the "Kotlin source, Java callers" interop conventions. They are custom because detekt's built-in rules can't express those conventions. Rule classes live in `src/main/kotlin/com/anthropic/detekt/`, and they are enabled under the `anthropic:` key in `config/detekt/detekt.yml`, which is where she can look to see which conventions are turned on.